A new Owner at an architecture firm hears three colleagues describe who gets a drafting plugin, and each uses a different word. One says to check the audience, another mentions default access, and a third talks about group access. She assumes she is looking for three unrelated controls.

All three are labels for a plugin's availability in a Claude Team or Enterprise organization. Availability decides whether members using claude.ai and Cowork can see the plugin, install it if they want it, get it installed automatically, or must keep it on. In **Organization settings**, the table shows it as **Audience**, and the menu at the end of the plugin's row calls it **Default access**. For a user group on Enterprise, the label is **Group access…**, and that group's own value replaces the organization-wide one for its members.